**Claude gave me three thinking blocks back to back. The middle one looks like noise, so I'd like to trim it from history. Any harm?**

Yes, the Claude API will reject the request. Consecutive thinking blocks form a run, and editing, reordering or dropping part of a run returns a 400 error. All three go back as they came, in the same order.

Trimming has a narrower allowance. Outside a tool loop, you may leave out the thinking from earlier turns, but not a block that sits between two blocks you keep. When you return tool results, every thinking block of the turn in progress is required. Adding the response's `content` to `messages` unchanged avoids all of these errors.